`retryRequest` is the rate-limit wrapper in the Zoom plugin's guide "Backend Automation with Server-to-Server OAuth". It tries the wrapped function up to 3 times by default. After an HTTP 429 response it waits `Math.pow(2, i) * 1000` milliseconds, an exponential backoff, and retries. Any other error is rethrown.

```javascript
const retryRequest = async (fn, retries = 3) => {
  for (let i = 0; i < retries; i++) {
    try {
      return await fn();
    } catch (error) {
      if (error.response?.status === 429) {
        // Rate limited - wait and retry
        await sleep(Math.pow(2, i) * 1000);
        continue;
      }
      throw error;
    }
  }
};
```